**Checking which model a subagent really ran on**

The `model` requested for a subagent is not always the one it begins with, because `availableModels` or some other override can change the choice. In the TypeScript Agent SDK, a finished task (`status: "completed"`) can report its starting model from Claude Code v2.1.174 onward. A background task (`status: "async_launched"`) reports the model that was active at the moment of backgrounding, from Claude Code v2.1.212 onward. Both values arrive in the same optional `AgentOutput` field, `resolvedModel`.

```typescript
// out: AgentOutput
if (out.status === "completed") console.log(out.resolvedModel);
```